**Q: Some turns in my Claude chat are trivial and others need real depth. Can I dial token spend up and down mid-conversation, or will that wreck my prompt cache?**

You can change it and keep the cache. The setting is effort, which controls how many tokens Claude spends on a response and trades thoroughness for token efficiency. To adjust it partway through, use per-message effort: a per-message `output_config` changes the effort level for later turns of the conversation. Doing it this way keeps the prompt cache, the stored prompt prefix that Claude Platform reuses to reduce processing time and cost. A conversation can therefore start at one effort level and move to another once the harder questions begin.